**Getting validated arguments for a flight search**

A flight search function needs a destination string, a properly formatted date and, optionally, an integer passenger count from 1 to 10. To have `claude-opus-5-6` supply arguments of that shape in responses that stop with `tool_use`, describe them in `input_schema` and turn on strict tool use with `"strict": True`. With the Claude API's Python SDK:

```python
import anthropic

client = anthropic.Anthropic()

search_flights = {
    "name": "search_flights",
    "strict": True,
    "input_schema": {
        "type": "object",
        "properties": {
            "destination": {"type": "string"},
            "departure_date": {"type": "string", "format": "date"},
            "passengers": {"type": "integer", "enum": [1, 2, 3, 4, 5, 6, 7, 8, 9, 10]},
        },
        "required": ["destination", "departure_date"],
        "additionalProperties": False,
    },
}

response = client.messages.create(
    model="claude-opus-5-6",
    max_tokens=1024,
    messages=[{"role": "user", "content": "Find flights to Paris departing June 1, 2026"}],
    tools=[search_flights],
)
```